**Forum answer: "I set `dangerouslyAllowBrowser` and still get a 401"**

> My prototype calls Claude from the browser with the TypeScript SDK. I set `dangerouslyAllowBrowser` to `true`, and I get a 401 `authentication_error`. The message starts with `CORS requests are not allowed for this Organization`. A new key didn't help.

A new key can't help, because your credential is valid. That message means an organization or workspace setting blocked a browser request. Legacy zero data retention (Legacy ZDR) and HIPAA readiness are two settings that do this, and no Claude Console setting overrides the block.

The SDK option does one thing here: it makes the Claude TypeScript SDK send the header `anthropic-dangerous-direct-browser-access: true`. It doesn't lift the block. It also leaves your API key visible to the people using the page, which is acceptable only in certain cases.

The fix is to move the call to a back end, and the way you build that back end matters. The block, like the rule that requires the header, applies only to requests that include an `Origin` header. Browsers add `Origin`, while server-side HTTP clients normally leave it out. If your back end simply forwards what the browser sent, `Origin` travels along, the Claude API still sees a browser request, and you get the same 401.

Have the server do this:

1. Accept the call from your front end.
2. Take the user's input out of it.
3. Create a new request to the Claude API with the server's own HTTP client and credential.